**Checking prompt cache reads for a Managed Agents session**

To learn how many tokens a session took from the prompt cache in Claude Managed Agents (beta), look for one total on the session object that `POST /v1/sessions` returns. That total is `usage.cache_read_input_tokens`. It is a token count, and the price of a cache read differs by model, so no single rate converts it into money for every model. The field is optional and formatted as int64.